A birdwatching app identifies species from written field notes using the Claude API. Its developer benchmarked the old version on last month's notes, then the new version on fresh ones, right after a deploy, from his home connection. The numbers look great and prove little.

A fair comparison puts the current setup and the changed one in the same run, on the same tasks, interleaved so that the two alternate. Latency varies with traffic load and time of day, which is why an earlier number is never the baseline. The prompt cache should be warm during the test. The requests should come from a client that sees what production sees, which a home connection may not.

He reruns with one fixed set of notes, alternating old and new, and checks the eval, his answer-quality task set, before claiming a win.